The Common Room plugin's roi-attribution skill names four tools that it works with:

- `commonroom_get_catalog`
- `commonroom_list_objects`, for CRM records
- `commonroom_query_analytics`, for rep actions
- `commonroom_list_action_logs`, for per-contact workflow history

The last of these comes with a condition. It is available only where contact actions are enabled, so the skill cannot count on it in every Common Room workspace.